**Worked example: getting a very long response through the Anthropic Go SDK**

A developer needs a lengthy answer from the Messages API, using `anthropic.ModelClaudeOpus5_6` and a large `MaxTokens` stored in a `params` value of type `anthropic.MessageNewParams`.

**First try.** The call `client.Messages.New(ctx, params)` returns `streaming is required for operations that may take longer than 10 minutes`. The Go SDK estimated the duration from `MaxTokens`, found it over 10 minutes, and declined to send the non-streaming request.

**Second try.** The developer gives `ctx` a 30-minute deadline. Nothing changes, since a timeout carried by the context does not prevent this error.

**Third try.** A request timeout goes directly on the call:

```go
message, err := client.Messages.New(ctx, params,
	option.WithRequestTimeout(30*time.Minute),
)
```

Now the request is sent; any non-zero value would have cleared the check, though it has to be long enough for the response. One ceiling is still in force: the default HTTP client stops waiting for response headers after 10 minutes.

**Fourth try.** A custom HTTP client makes a longer wait possible:

```go
client := anthropic.NewClient(
	option.WithHTTPClient(&http.Client{}),
	option.WithRequestTimeout(30*time.Minute),
)
```

The SDK-side obstacles are gone, yet an idle connection can still be dropped along the way.

**Final version.** The developer moves to `client.Messages.NewStreaming()`, the recommended remedy. Streams have their own guard against silence: after starting, a stream fails by default when 5 minutes go by without data. To tolerate pauses differently, the developer can pass `option.WithStreamIdleTimeout()` to the client or to the individual request, where a value of `0` means there is no idle limit.